Rules 1 and 2 of `ADDITIONAL_GUARDRAILS`, the conduct-rule string in Anthropic's Python support chatbot example for the Claude API, tie the assistant to Acme Insurance's catalog. Rule 1 restricts information to the insurance types listed in the offerings. Rule 2 covers requests outside that list and asks for a polite statement that the service isn't provided. The excerpt below omits rules 3 to 5:

```python
ADDITIONAL_GUARDRAILS = """Please adhere to the following guardrails:
1. Only provide information about insurance types listed in our offerings.
2. If asked about an insurance type we don't offer, politely state
that we don't provide that service.
"""
```